Ingrid, who owns her biotech startup's Claude account, is tired of researchers being cut off mid-analysis. She sees that a spending cap can be set to "unlimited" and tells her cofounder this might turn their plan into a flat fee with no usage charges.

Half of that is right. On a usage-based Claude Enterprise plan, Owners can set spend limits to "unlimited" in Organization settings > Usage, which removes that cap. It does not remove the charges: everything the researchers consume is still billed. There is no way to disable billing for usage, because usage-based pricing is a core part of the Enterprise plan. Ingrid can choose "unlimited" if interruptions from limits cost more than the extra spend, but her cofounder's forecast has to keep a usage line in addition to the seat fee.